Say a Python script should print events live and also keep a list of each turn's complete message from Claude. Create the beta tool runner, which runs tools on your behalf, with `stream=True`. The loop variable is then a `BetaMessageStream`: iterate it for events, and call `get_final_message()` on it for the accumulated message.

```python
turns = []
for message_stream in runner:
    for event in message_stream:
        print(event)
    turns.append(message_stream.get_final_message())
```